**Does a human look at every MCP connector submitted to the Claude directory, or is it automated? And does it go live on its own?**

Every MCP connector submission to the Claude directory gets an automatic scan from Anthropic, and only some submissions also get a review from a person. By default, Anthropic approves a submission as a Community connector, Community being the label a published connector is listed with by default.

Approval isn't guaranteed. Either the scan or a person can ask for changes or decline the listing.

It doesn't go live by itself, either. After Anthropic approves the connector, you publish it by selecting **Publish** in the developer portal at claude.ai/directory/manage.